**The image `<Relationship>` entry for a slide**

A `<Relationship>` entry in `ppt/slides/_rels/slideN.xml.rels` is required for every image embedded in a PowerPoint slide. The pitch-deck skill's XML reference (Pitch Agent plugin, anthropics/financial-services) shows one for a logo. Its `Id` matches the `r:embed` value in the picture's `<a:blip r:embed="rIdLogo"/>`, and its `Target` names the media file. The reference warns that invalid XML or missing relationships can corrupt the entire file.

```xml
<Relationship Id="rIdLogo" 
  Type="http://schemas.openxmlformats.org/officeDocument/2006/relationships/image" 
  Target="../media/logo.png"/>
```